Someone handling privacy work with no regular attorney is told during setup where to find one. The quickest route named is the referral service of the professional regulator, and many offer free or low-cost initial consultations. In the US that means the state bar; in England & Wales, the SRA or Bar Standards Board; in Scotland, Northern Ireland, Ireland, Canada or Australia, the Law Society; elsewhere, the jurisdiction's equivalent. Legal aid organizations are suggested for individuals, and SCORE mentors and local law school clinics for small businesses. This guidance comes from the privacy-legal plugin's `cold-start-interview` skill in Anthropic's claude-for-legal GitHub repository.